A subtitle-translation tool on Claude Opus 5 gives users two controls: a quality slider and a checkbox that skips the model's reasoning step. Most combinations work, but ticking the box with the slider at its top two positions produces a 400. The slider maps to `output_config.effort` in the Claude Messages API, and the checkbox sends `"thinking": {"type": "disabled"}`. Claude Opus 5 accepts disabled thinking only at effort `high` or lower. Combined with `xhigh` or `max`, it is rejected with a 400. The tool should either cap effort at `high` while the box is ticked, or omit `thinking` at the top two levels, which on Claude Opus 5 runs adaptive thinking. These fields are a valid pairing on Claude Opus 5:

```json
"thinking": {"type": "disabled"},
"output_config": {"effort": "high"}
```